**Q: My understanding is that startups seeing early agent wins usually focus on just one problem. Is that accurate?**

Yes, according to Anthropic's November 2025 article "Building AI agents for startups", which describes the pattern as consistent. Startups getting early wins pick one high-impact problem where automation would free up their most stretched resource. The article names three examples: candidate screening that consumes founder time, support requests that pile up, and lead qualification that keeps sales teams away from real prospects. The selection test is therefore about where the company is most constrained, and the first agent goes to work on that single bottleneck.